**`invalid_grant` on a Linked billing refresh**

`invalid_grant` from `auth.claude.com` means a customer's refresh token can't be used now, so stop refreshing that customer. In Linked billing (Claude Platform OAuth, beta) the response doesn't give the reason. The usual causes are:

1. The customer's organization is suspended.
2. Something on your side, such as an archived workspace, when every customer's refresh gets the error at the same time.
3. The token expired or was already used, the connection ended, or its workspace was archived. Link the customer again.

Check the first two before you relink anyone.